**Guarding a signed-in user when an MCP App frames your site**

Protecting a signed-in user's data in a site that an MCP App embeds in Claude takes four server-side measures together. Limit who can frame the site with a `frame-ancestors` directive. Let a cookie-authenticated request change data or open a WebSocket only when its `Origin` header equals your own origin. Reject cookie-authenticated requests marked `Sec-Fetch-Site: cross-site`, except where `Sec-Fetch-Mode` is `navigate` or `Origin` is yours. Finally, every response that holds the user's data, scripts and style sheets included, should carry this header:

```text
Cache-Control: no-store
```